**Active CA certificates per MCP tunnel: a limit of two**

A CA (certificate authority) certificate is registered on a tunnel through the Tunnels REST API of MCP tunnels on Claude Platform (research preview):

```http
POST /v1/tunnels/{tunnel_id}/certificates
```

Up to two can be active on the same tunnel at once, and that overlap allows zero-downtime rotation. The server certificate that the proxy presents must be signed directly by a registered CA.